**Q: New to this. Which headers does the skill version download call in the Claude API accept, and are any of them mandatory?**

The beta Download Skill Version Content endpoint (`GET /v1/skills/{skill_id}/versions/{version}/content`) lists three headers, and each one is marked optional:

- `anthropic-version`, a string
- `anthropic-beta`, an array of AnthropicBeta values
- `anthropic-workspace-id`, a string

Authentication comes on top of these. A direct request to `api.anthropic.com` carries the API key in `Authorization: Bearer $ANTHROPIC_API_KEY`, and Anthropic's sample call also sets `anthropic-version: 2026-10-21`. One beta value matters for the path: when a request carries the `skills-2025-10-02` beta header, `version` is a Unix epoch timestamp instead of a version ID.